A developer building a tutoring app plans to give her agent arithmetic tools, and she would like to see how the Claude Agent SDK for Python tests that kind of setup against the real Claude API.

The SDK's e2e-tests README describes a file for this, `test_mcp_calculator.py`, which tests MCP (Model Context Protocol) integration with calculator tools. It lists six tests. `test_basic_addition` verifies that the add tool executes correctly, and `test_division` tests division with decimal results. `test_square_root` validates square root calculations, while `test_power` tests exponentiation. `test_multi_step_calculation` verifies that multiple tools can be used in sequence. The last one, `test_tool_permissions_enforced`, ensures that the permission system works correctly. For a tutoring problem that takes several operations in a row, the multi-step test is the closest match to her case.